**Canned status lines in a podcast production tool**

"Still working on it…" rotates on screen every few seconds while a Claude agent cuts show notes, checks guest names and files episode metadata through its tools. The developer wrote those lines himself because the agent had gone quiet during the run. Producers noticed quickly that the lines say nothing about their episode.

On Claude Platform, the application can ask Claude for the update instead of making one up. The means is a turn-scoped system message, a system message whose scope is a turn. When the tool-calling agent has been quiet, the podcast tool sends such a message asking Claude for a progress update. Anthropic's thinking example "Reminding a quiet agent to send progress updates" shows the pattern, and it pairs the message with a count of silent tool-calling steps that tells the application when to send it.